**Briefing: why one tool can appear twice in Cowork**

Anthropic's small-business plugin declares every connector in its router map in a manifest, `.mcp.json`, so that Cowork's plugin page can list them. Cowork registers each declared server under the plugin's name, for example `small-business:trello`. It does not always merge that entry with the same product already connected to the owner's account. An owner with Trello attached may therefore see `Trello` authorized and `small-business:trello` unauthorized. The plugin's connector-neutrality file notes that it cannot make Cowork show one entry, since this is a platform behaviour.

The file's answer is that identity belongs to the product and not to the registration: `small-business:<name>` and `<name>` are one connector. Skills call whichever entry is authorized and never both. When both are authorized, the owner's account-level entry is used, because it already has consent and survives a plugin uninstall. Two registrations of one vendor never raise the source-of-record question, which asks the owner which of two vendors should supply a figure.

A live account entry means the connector is connected, even when the plugin's copy is unauthorized. Skills should not report it missing or ask the owner to authorize the copy. If only an unauthorized plugin copy exists, the skill says once that the owner can authorize it from the plugin's Connectors tab or add the connector to their account directly. Neither option ranks above the other.

The two registrations also produce different tool names:

```
mcp__plugin_small-business_<server>__<tool>
mcp__<Server>__<tool>
```

The first form is plugin-scoped and the second is the owner's own. Anything that matches on tool names must match both.